**Q: Our signup has to go verify identity, check eligibility, then submit. In Claude Commerce Agents, what stops the agent from jumping straight to submit?**

The backend does. In Anthropic's anthropics/commerce-agents repository, ordered flows like yours, or holding seats before confirming them, are enforced in the backend. Keep the flow's state there, keyed by session. When a call arrives before the step it depends on, raise your own exception class. Then map that class in an executor subclass (`domain_error`) so the tool result names the missing step instead of reading as a system failure. With the missing step named in the result, the model can tell the customer what comes first.